With credentials from her new OAuth app in hand, a data scientist is about to paste the connection command into her conversation with Claude and let it run there. She pauses to check the exact command and where it belongs.

For the Asana plugin, the Asana V2 MCP server is added to Claude Code with this command:

```bash
claude mcp add --transport http \
  --client-id YOUR_CLIENT_ID --client-secret \
  --callback-port 8080 \
  asana https://mcp.asana.com/v2/mcp
```

She replaces `YOUR_CLIENT_ID` with the Client ID of her Asana app. The command should be run in the terminal, not inside a Claude prompt, because the secret is entered at a hidden prompt. `--client-secret` is deliberately left without a value so that Claude Code asks for it, and `--callback-port 8080` has to match the port in the redirect URL she registered in Asana.